Every Claude Code artifact, a live web page built from a session's work, is private to its author by default. When ready, the author can share it with teammates and the organization directly from the page. Sharing has a limit: as Anthropic stated on June 18, 2026, artifacts are viewable only by authenticated members of the organization and cannot be made public.